**Does letting Claude reason between tool calls rule out zero data retention?**

No. Interleaved thinking, the Claude Platform feature in which Claude can think about each tool result before making another call or answering, is eligible for zero data retention (ZDR). The eligibility has one qualification: restrictions apply to Covered Models. If you plan to use ZDR, check whether the model you call is a Covered Model before you rely on the feature's general eligibility.

This is worth knowing even if you never asked for interleaving. It is on by default in the Messages API as part of adaptive thinking, and it is always on in Managed Agents, which sets adaptive thinking itself.